**A role mapping that is unsafe with Google or GitHub Actions**

Google, GitHub Actions and similar providers use one issuer URL to sign tokens for every customer, so an outsider can obtain a token for the audience of your self-hosted Claude Managed Agents server. With such a provider, the `roles` entries below aren't safe. They come from a sample single sign-on entry that makes `cma-admins` administrators and groups matching `eng-*` developers, placed in the settings file under `auth.issuers`:

```yaml
auth:
  issuers:
    - name: okta
      issuer_url: https://login.example.com/oauth2/default
      audiences: [api://cma-server]
      roles:
        - group: cma-admins
          role: admin
        - group: "eng-*"
          role: developer
```